A historical map viewer runs on several clouds, and its upload form needs one rule for how large a scan may be before it goes to Claude. The developer's current check allows 8 MB everywhere.

The per-image ceiling depends on the platform and is measured on the base64-encoded image. The Claude API and Claude Models on Google Cloud (Google managed) allow 10 MB. Amazon Bedrock allows 5 MB, so an 8 MB encoded scan that is fine on the first two is too big there. A single rule that covers all three is 5 MB after encoding. On Amazon Bedrock and the Google-managed platform, base64 is also the only image source available.

Pixel dimensions have their own cap of 8000x8000 px per image. A stricter cap applies to every image once a request holds more than 20; staying at or below 3,000 px per side satisfies it on all platforms.